**`user_profile_id`: when the key is written**

`user_profile_id` is an optional field, and it follows the optional-field rule of the beta Access Transparency transparency log (Claude Compliance API). What enters the leaf, the log entry for an event, depends on the value that the Activity Feed serves:

- A string, including `""`: the key enters with that string.
- Omitted or `null`: the leaf has no such key.
- Any other JSON value: the verifier rejects the served event.

As a result, a leaf never contains `"user_profile_id":null`.